The Message Batches API endpoint `DELETE /v1/messages/batches/{batch_id}` is meant for batches that are past processing. For a message batch whose Claude requests are still in progress, the order is to cancel the batch first and delete it second. Cancellation might not take effect immediately.

```
DELETE /v1/messages/batches/{batch_id}
```